**Q: I run operations and I'm wary of tools that act outside our established processes. I heard the Process Street integration for Claude is pitched as working inside them, in an auditable way. Is that how it's described?**

Yes, that matches the claim in the Process Street listing on the Claude marketplace. The listing says the integration "provides real operational context and a controllable, auditable way to work inside your existing processes." It adds that this makes it "easier for teams to get answers and take action directly within Process Street." Both statements are the listing's own description of the integration, and they follow its account of what users can do, such as inspecting run history and triggering new runs.